An engineering manager at a game studio has three worries about the code his team ships: where its open source comes from, how quickly flaws get fixed, and which weaknesses an attacker could actually follow.

Three partner products on Claude Marketplace's "Agents and products" page speak to these worries, according to their own listings. Chainguard's listing says it secures the software supply chain and calls it "the trusted source for open source, built for engineers and AI agents." Checkmarx's listing says it helps find, prioritize, and fix vulnerabilities faster, with Claude-powered agents built for security and engineering teams. Rubrik Code Guardian's listing reads, "Find the attack paths in your code that matter, and fix them first." To see whether the studio could buy one with part of an Anthropic commitment, he selects "Request to buy", since Marketplace buying is in limited preview.